**Which Anthropic legal terms cover my Claude Code data?**

The type of account determines which agreement to review for the full rules on Claude Code data. Someone on Free, Pro, Max, or Ultra should read Anthropic's Consumer Terms. Someone on a Team or Enterprise plan, or using the API, should read Anthropic's Commercial Terms of Service instead. Both groups also have one document in common, the Anthropic Privacy Policy.